**First time wiring up Claude Platform OAuth. Could someone show the complete opening request of the approval flow?**

The flow in Claude Platform OAuth (beta) opens with a pushed authorization request (PAR): a `POST` to `https://auth.claude.com/v1/oauth/par`. Its body combines your client authentication parameters with the authorization parameters, as JSON or form-encoded data:

```json
{
  "client_id": "<client ID>",
  "client_assertion_type": "urn:ietf:params:oauth:client-assertion-type:jwt-bearer",
  "client_assertion": "<JWT from your identity provider>",
  "response_type": "code",
  "redirect_uri": "<registered redirect URI>",
  "scope": "billing:attribution",
  "state": "<random single-use value>",
  "code_challenge": "<PKCE challenge>",
  "code_challenge_method": "S256",
  "connection_type": "organization_shared",
  "connection_auth_target": "platform",
  "user_profile_id": "<customer's user profile ID>"
}
```

Four parameters have fixed values: `response_type`, `code_challenge_method`, `connection_type` and `connection_auth_target`. A confidential client can send `client_secret` in place of the two assertion fields. Sign-in requests have their own scopes, tokens and claims, which take precedence where they differ.